Kustomize overlays drive every deployment at a pet-grooming marketplace, including the link between Claude and its appointment server. Working through upkeep steps, the developer finds instructions for Helm and for Docker Compose, with nothing for her tool, and starts improvising.

She doesn't need to. For a Claude Enterprise MCP tunnel deployed with Argo CD or `kubectl apply`, which includes Kustomize, the rule is to follow the Helm instructions wherever the tool has none of its own. If a step does cover her tool, or says otherwise, that step wins. The Helm commands use `values.yaml` and the name `mcp-tunnel`, and a different install name replaces `mcp-tunnel` throughout.

One part doesn't carry over. Every `kubectl apply` install uses the option called your own server certificate, so she skips the check for automatic renewal and renews the server certificate herself.